**Q: What goes under "Classification" in the grant-rfp-writer organization profile?**

Codes, a size standard and certifications go there. In the grant-rfp-writer skill from Anthropic's Small Business plugin, the classification part of the organization profile records the NAICS codes used for contracting and the NTEE code used for nonprofits. It also records the organization's size standard, measured against the relevant NAICS code. Last come any set-aside certifications the organization holds. The skill names 8(a), HUBZone, WOSB or EDWOSB, SDVOSB and minority-owned certifications, along with their state and local equivalents. Among all the fields in the profile, the skill singles out these certifications as the highest-leverage one.